`POST /v1/user_profiles/{id}/enrollment_url` creates a Verification Portal enrollment link on Claude Platform on AWS, in place of `POST /v1/user_profiles/{id}/action_urls`. An end customer uses the link to connect their user profile to their Anthropic organization. The request takes no body and needs this beta header:

```
anthropic-beta: user-profiles-2026-08-18
```

The response has the same `url` and `expires_at` fields as the `action_urls` response.